**Q: Someone told me the math outputs of Anthropic's `k12-lesson-differentiation` skill are capped at 3 pages for the teacher plan and 2 pages per worksheet. True?**

True. The math reference of the `k12-lesson-differentiation` skill, in the anthropics/k12-teacher-skills repository, limits the teacher differentiation plan to a maximum of 3 pages and each of the three student worksheets (below, at and above tiers) to a maximum of 2 pages.

For the teacher plan, the skill translates the 3-page cap into a length budget of about 1,200 rendered words. When the plan runs long, Claude is told to tighten the tier sections and overview first. The two sections "Why this works (1)" and "Why this works (2)" are required and cannot be dropped to meet the budget.